**How does Vanta pick which AI model to use?**

Vanta, the trust management platform company, uses what it calls an "eval driven framework". In practice, it runs extensive tests with golden datasets, reference datasets used for evaluation, to find the best model for a specific customer problem. Vanta's Claude case study describes this process being applied to the remediation instructions feature, which tells customers how to fix failing compliance tests. When Vanta evaluated models for that feature, Claude stood out, and its code generation results led Vanta to choose it. VP of Engineering Iccha Sethi described the work as running "eval tests and comparisons of Claude versus other models."